**`redacted_at` on a memory version**

`redacted_at` is a field of the `BetaManagedAgentsMemoryVersion` object in the Claude API's beta memory stores. That object is one entry in a memory's history, recording a single change and who made it. Checking `redacted_at` is the way to learn whether the version was redacted. In a response it can appear as a timestamp:

```json
{
  "redacted_at": "2019-12-27T18:11:19.117Z"
}
```